Fresh recommendations inside a custom app can come from Claude itself instead of from static logic. A person who built a bucket list tool as a Claude artifact can ask for a control that passes the saved experiences to Claude, requests an unconsidered idea matching the patterns in those picks, and displays the reasoning behind it. Claude Academy's example labels this control "Surprise me with something new". It works because artifacts, the apps Claude builds in conversation, can call Claude directly.